# Design note: choosing Claude Academy readings for a team that uses Claude

**Goal.** A team already working with Claude needs short background reading on two subjects: judging answers and managing cost. The selections below come from the "How AI works" collection on Claude Academy.

**Shared reference.** The tutorial "The 4 Properties of AI" serves as the item to keep at hand. It is a full overview of the 4 properties of AI, written as a quick reference to what makes AI capable in some situations and limited in others.

**Judging answers.** Two items from the "Capabilities and limitations" part are included, and they differ in what their tactics do. "Why does bias exist in AI models?" explains what bias is and why it may occur, and its tactics are for spotting bias in AI conversations. "What is sycophancy in AI models?" gives the meaning that AI researchers attach to sycophancy and says when it is more likely to appear, and its tactics are for steering AI towards truth.

**Managing cost.** Tokens are the unit in which Claude usage is measured, for a usage bill and equally for the point at which a rate limit kicks in. The reading chosen here is "How context affects Claude's performance and cost," from the "Going deeper" part. It covers where Claude's answers come from, where more tokens than expected may be used, and how to make the tradeoff between cost and quality intentionally.